An AWS account previously used by a different Anthropic organization can still hold your Amazon S3 bucket for Enterprise Frontier Safeguards (in beta). The first move is to verify that the deployed file is the one the **Connect storage** dialog issued for this bucket, then retest. A fresh bucket name, with its own key and roles, is needed if that retest fails or if the account never had another organization on it. These steps answer the **Test setup** check that begins "Another organization's External Storage".